**Making Claude's code edits fit existing code**

Edits that avoid errors and match the surrounding code depend on Claude knowing the file's structure beforehand. Suppose an agent built on Claude has to add a new route, such as `/items`, to `main.py`. Claude can do this safely once it has looked at the file's contents and seen how the code is organized. The step that delivers this is an inspection of the file ahead of the change: Claude reads `main.py`, and the write comes second.